One error function was supposed to cover everything in a Rust weather-alert service, which makes both ordinary and streaming Claude requests. The developer finds that the two kinds of failure arrive as different types.

In the Claude API Rust SDK, a failed call returns a `CallError`, and a stream that fails after it starts returns a `StreamError`. Both are in the `anthropic` crate's root. `ErrorCode`, which names one specific cause of an API error, is in `anthropic::error`.

```rust
use anthropic::{CallError, StreamError};
use anthropic::error::ErrorCode;

match err {
    CallError::Api(error) if error.error_code()
        == Some(&ErrorCode::EnforcedSpendLimitReached) => { /* spend cap */ }
    CallError::Api(error) => { /* any other error response */ }
    _ => {}
}
```

The first arm that matches wins, so the narrower pattern goes first. With the unguarded `CallError::Api(error)` arm on top, the spend-cap arm would never run.